**What exactly is BlackLine Systems on the Claude Marketplace?**

BlackLine Systems appears on the Claude Marketplace as an agentic finance and accounting platform powered by Claude, Anthropic's AI model. Its listing carries the tagline "Audit-ready AI for every finance and accounting process, from close to cash." That range matches two capabilities the listing describes: accelerating the financial close, through work such as reconciliations and consolidation, and optimizing invoice-to-cash operations, through work such as collections and cash application. The listing also covers unifying financial data, orchestrating workflows and governing AI-driven activity.